# Design note: repository contents that Claude Code won't follow when creating a worktree

Creating a worktree, the separate working directory behind `claude --worktree`, means writing files and running git. Symlinks and git configuration in a repository can influence where files land and which programs run. Claude Code handles three such cases restrictively.

**Symlinked paths.** When `.claude`, `.claude/worktrees`, or the worktree directory itself is a symlink, Claude Code refuses to create the worktree and names the symlinked path in the error. Removing the symlink and retrying resolves it. Before v2.1.212, a committed symlink at one of those paths was followed, and creation could put files outside the repository.

**Filter drivers.** A filter driver, such as the one Git LFS uses, is a shell command. One defined in the repository's own git config could have been written by anything able to write to the repository, including Claude, so Claude Code skips these drivers during creation. Versions before v2.1.247 ran them.

**Keys that point Git LFS at a program.** Settings such as `lfs.customtransfer.<name>.path` and `lfs.standalonetransferagent` in the repository's config stop creation with `Git was not run: the repository's own git config sets <key>`. The response depends on ownership. A setting you made belongs in your global git config, so move it there. An unfamiliar one should be removed from the repository's config, since a tool or checkout you don't trust may have written it. Retry once the repository's config no longer contains the key.